**We block some files with deny rules in Claude Code. Will those refusals show up as rejections in the edit decision metric?**

Mostly not. When a `Read` or `Edit` deny rule refuses an Edit or Write call, most of those calls don't increment `claude_code.code_edit_tool.decision`, so that metric isn't a reliable count of what such rules blocked.

What this OpenTelemetry metric does count is permission decisions for Claude Code's three code editing tools: Edit, Write and NotebookEdit. It isn't limited to a person approving or rejecting a change. Decisions made by a permission mode, a permission rule or a hook increment it as well, with the `Read` and `Edit` deny rule refusals above as the exception.